**Q: I'm new to admin work and trying to understand the plumbing. When our staff use Claude Desktop through Microsoft Foundry, I assumed their chat history gets saved up in the cloud with the provider. Is that how it works?**

Not quite. Two things go to two different places. Inference, the step where the model processes a request and produces a reply, goes through the cloud provider that your organization configures, which in your case is Microsoft Foundry. Conversation history, on the other hand, is stored locally. Anthropic described this arrangement in its June 22, 2026 announcement of the full Claude Desktop app, in beta, and it applies equally when the app is used through AWS or Google Cloud.